**`<example>` and `<examples>` tags**

The `<example>` and `<examples>` tags are labels in angle brackets that help Claude tell the examples in a prompt apart from your instructions. In a prompt on Claude Platform, a pair of `<example>` tags goes around each individual example, and one pair of `<examples>` tags goes around the whole set. The three dots below stand for further examples.

```text
<examples>
<example>
Product: Kenya AA, ground
Rating: 4 out of 5
Review: Great coffee, but it took nine days to get here.

Nine days is too long. Sorry. Glad the Kenya held up.
Sam
</example>
...
</examples>
```